**Q: Listing Claude skills on Microsoft Foundry: which auth header and which URL? I normally send `Authorization: Bearer`.**

For List Skills on Microsoft Foundry, send your key in a header named `api-key`, with no `Bearer` prefix. The URL is built from your Foundry resource name:

```bash
curl https://$ANTHROPIC_FOUNDRY_RESOURCE.services.ai.azure.com/anthropic/v1/skills \
    -H 'anthropic-version: 2026-10-21' \
    -H "api-key: $ANTHROPIC_FOUNDRY_API_KEY"
```

Two environment variables are involved. `ANTHROPIC_FOUNDRY_RESOURCE` supplies the first part of the hostname, ahead of `.services.ai.azure.com`, and `ANTHROPIC_FOUNDRY_API_KEY` supplies the key. The path has an `/anthropic` prefix, so the endpoint that is `/v1/skills` on `api.anthropic.com` becomes `/anthropic/v1/skills` on Foundry. The `anthropic-version: 2026-10-21` header is the same as in a request to the Claude API.